A hospice bought Claude Enterprise last quarter, and its IT lead assumed that the purchase alone put patient-related work under a HIPAA agreement. An auditor asks for the accepted agreement, and nobody can find one.

A standard Claude Enterprise plan carries no Business Associate Agreement (BAA) coverage until the organization's Primary Owner acts. Two things are needed for Claude Enterprise features to be covered:

1. The Primary Owner opens the HIPAA-ready Claude Enterprise organization settings and activates HIPAA compliance under "Data and privacy."
2. The Primary Owner accepts Anthropic's BAA, which can be done directly during that activation.

The IT lead's first job is to find out who holds the Primary Owner role, since these steps belong to that person. Once they are done, coverage applies to the features listed as Eligible Services, and Claude Code (local mode) and Claude Cowork (local mode) need a further configuration.